"Orchestrator", in the Claude Managed Agents host-side secret pattern, means the process reading the session's SSE stream. It receives `agent.custom_tool_use`, makes an allowed call with its own credentials, and sends the output back as `user.custom_tool_result`. In TypeScript, with `result` holding the call's output and `event` the tool-use event:

```ts
await client.beta.sessions.events.send(session.id, {
  events: [{
    type: 'user.custom_tool_result',
    custom_tool_use_id: event.id,
    content: [{ type: 'text', text: JSON.stringify(result) }],
  }],
})
```